Temper, Datadog's kernel for verifying and running agent-written specifications, plays three roles in the dark factory for Helix, Datadog's Kafka-comparable streaming service. A dark factory is a process where agents keep working without humans on the virtual factory floor. First, Temper is the agent control plane for managed agents, covering sessions, roles, work queues and lifecycle. Second, it is the tool-builder layer, which lets agents bridge software development lifecycle (SDLC) tooling such as Git, CI and deployment with small Temper apps. Third, it is the Helix control API, the lifecycle surface around the data plane that exercises the workload.